Gluing strings together and parsing the result by hand is how a Ruby restaurant-reservation bot currently learns which table Claude wants to book. Its developer streams the reply, appends every scrap of the booking tool's arguments to a buffer, and decodes the buffer at the end.

The Anthropic Ruby SDK already does that work. Tool input arrives in a stream as fragments, but the accumulated message, which `stream.accumulated_message` returns after waiting for the stream to end, holds it parsed. Its content blocks of type `:tool_use` expose the arguments through `input`:

```ruby
stream = client.messages.stream(
  model: :"claude-opus-5-6",
  max_tokens: 64000,
  tools: tools,  # includes the booking tool
  messages: [{ role: "user", content: "Table for four on Friday at seven" }]
)

stream.accumulated_message.content.each do |block|
  puts block.input if block.type == :tool_use
end
```

The comparison uses the Ruby symbol `:tool_use`. The buffer and the manual decoding step can be deleted.